**Why a plain user message cannot fail the thinking check**

On Claude Haiku 5.5 and other preserved-thinking models, the Claude API verifies replayed thinking blocks against the conversation that produced them. An ordinary user message holds no thinking, so it gives that verification nothing to refuse. A client can use this when history gets too long: condense everything into a single summary message, add the new user turn, and send no earlier turns or earlier thinking. The recommended client-side shape built on this idea is simple compaction.